**Q: I want to turn off key polling for a federation issuer in the Claude API. I just send `jwks_polling_disabled: true`, don't I?**

That request is rejected. Despite its name, `jwks_polling_disabled` can't be used to pause polling. The system pauses JWKS (signing-key) polling for a federation issuer automatically, and the parameter exists so that you can re-enable polling after such a pause. The only boolean accepted is `false`. Send it to `POST /v1/organizations/federation_issuers/{federation_issuer_id}` with an `org:admin` OAuth access token:

```json
{"jwks_polling_disabled": false}
```

The returned `FederationIssuer` object includes `jwks_polling_disabled_at` and a `poll_status` object with `consecutive_failures`, `last_fetched_at` and `next_poll_at`.